**Q: I administer Claude Desktop on an LLM gateway, and my developers want the whole 1M tokens in the Code tab rather than a summary near 400K. What do I change?**

Add a `modelSettings` entry for each model version to Claude Code managed settings, and do so on each device. By default, from Claude Desktop 18.19841.1, a Code session compacts (summarizes the conversation) near 400K tokens on a model ID containing the name of a current model with a native 1M context window, such as `bedrock/us.anthropic.claude-opus-5`. The entries let those sessions use the full 1M tokens.

Be careful with the rollout: new managed settings can replace Claude Desktop's policy, including the sandbox. Follow the procedure titled "Add a key to Claude Code managed settings" when you add the entries.